# Many questions about the same long document, sent as a Claude batch

Picture thousands of batched requests that each ask Claude something different about one shared document, with prompt caching applied to the common part. Processing may run past 5 minutes, so a longer-lived cache entry has a better chance of being hit by later requests. The option to consider for such Message Batches API jobs is the 1-hour cache duration.